Adding, completing and finding tasks are the actions named by the task tools that Claude gets for Todoist. For adding there is `add-tasks`, and for completing there is `complete-tasks`. Finding is split across three names: the general `find-tasks`, the date-oriented `find-tasks-by-date`, and `find-completed-tasks` for completed ones. These five task tools appear in the Claude marketplace listing of the Todoist plugin.